Which reading fits depends on how specific the question is. A developer who needs techniques for prompting Claude itself, such as XML structuring or prompt chaining, should open the "Prompting best practices" page. A developer after the general craft of prompt engineering, past what is particular to Claude, is served by a separate piece on Anthropic's blog. That post, on best practices for prompt engineering, is found at https://claude.com/blog/best-practices-for-prompt-engineering.